**Q: Let me check that I have this straight. With Claude Managed Agents I don't write the agent loop myself, the way I would with the Messages API?**

A: Correct. Claude Managed Agents (CMA) is a hosted agent harness. You define the agent, meaning its model, its prompt and its tools, and Anthropic runs the rest server-side: the agent loop, the execution of tools, and a sandboxed Linux container for the agent to work in. The Messages API is the alternative, and there the developer builds the loop. CMA is meant for work that is long-running, asynchronous and stateful.